**Registration entry: from selectors to SPIFFE ID**

A registration entry is SPIRE's mapping between a workload's runtime selectors (for a Kubernetes pod, typically namespace and service account) and its SPIFFE ID, a URI of the form `spiffe://<trust-domain>/<path>`. Every workload that calls the Claude API through Workload Identity Federation with a SPIRE identity must have one. A workload that has an entry needs no new one. Its current SPIFFE ID is the value to use in the `subject_prefix` of the Anthropic federation rule.